**Two annotated requests for matching Claude API spend to token counts**

The pair of Usage and Cost Analytics API reads below is set up so that the rows of one can be divided by the rows of the other. `START` and `END` are placeholders.

```
GET /v1/organizations/analytics/usage
    ?starting_at=START&ending_at=END
    &group_by[]=model&group_by[]=service_tier

GET /v1/organizations/analytics/cost
    ?starting_at=START&ending_at=END
    &group_by[]=model&group_by[]=service_tier&group_by[]=token_type
```

**The window.** `START` and `END` are the same in both requests, and each is a midnight in UTC. `END` has a ceiling as well. Each endpoint returns a `data_refreshed_at` value; take whichever of the two is earlier and keep `ending_at` no later than that.

**The shared groupings.** Both reads split by `model` and `service_tier`. Where prices differ by `context_window`, `speed` or `inference_geo`, add that dimension to both requests, so that each row covers a single price.

**The extra grouping.** Only `/cost` takes `token_type` here. Its values double as field names in the `/usage` response, which reports counts such as `uncached_input_tokens`, `cache_read_input_tokens` and `output_tokens`. A cost row therefore names the usage field that serves as its denominator.

**Before trusting the output.** Discard `priority` rows, whose token cost reads zero. For any model with long context pricing, where the price depends on how long the prompt is, confirm the resulting rate against Anthropic's Pricing page before putting it to use.